**When audio, video and chat controls work in a Zoom Windows app**

An app built on the Zoom Windows Meeting SDK can work with a meeting's audio, video or chat only within a limited window. Ask for a controller too early, for example with `GetMeetingAudioController()`, and the result is `nullptr`. Keep a controller pointer after the meeting has ended and it is no longer valid. The window opens at the status `MEETING_STATUS_INMEETING` and closes at `MEETING_STATUS_ENDED`. This rule comes from the authentication-pattern guide for the Windows Meeting SDK, part of the partner-built Zoom plugin in Anthropic's knowledge-work-plugins repository, which labels controller availability "CRITICAL".